**Q: A teammate told me Claude's Railway connector can only look up feature flags, and there's no tool for setting or removing one. Is that so?**

Your teammate is mistaken. Managing feature flags is one of the actions that Claude can take with the Railway connector, and four of its tools are devoted to them: `get-feature-flag`, `set-feature-flag`, `list-feature-flags` and `delete-feature-flag`. The set therefore includes tools for setting and deleting a flag alongside those for getting and listing. Note that `list-feature-flags` is plural, while the other three names use the singular `feature-flag`. As a general rule of the connector, destructive actions are gated behind explicit confirmation.